Every Monday, an amateur football league's agent starts three large jobs in one session, for match reports, player statistics and fixture changes. The developer multiplied 64 by three and expected 192 agents at once, but the number never passes 128.

The jobs are dynamic workflow runs on a self-hosted Claude Managed Agents server, and two caps apply. `workflows.max_live_threads_per_run` (`CMA_WORKFLOWS__MAX_LIVE_THREADS_PER_RUN`) limits a single run to `64` agents at once by default. `workflows.max_live_threads` (`CMA_WORKFLOWS__MAX_LIVE_THREADS`) limits all of one session's runs together to `128` by default, and the league has reached that cap.

Setting `workflows.max_live_threads: 192` makes room for three full runs. That value needs `store.backend: postgres`, where the maximum is `2000`, because `memory` stops at `128`.